To add a new skill through the Claude API, a client sends a POST request, and to list skills it sends a GET request. Both requests go to one URL path with no skill ID in it:

```
POST /v1/skills   (create a skill)
GET  /v1/skills   (list skills)
```

These are the Create Skill and List Skills endpoints of the Skills API, which is in beta.